**Survey answers and duplicate records in the compliance feed**

Anthropic's Compliance API shows that a member responded to their organization's in-app survey, but the entry for that submission does not show what the member said. Counting these entries can overstate the number of responses, since one response may be logged several times if its submission was retried. The activity type to filter on is `claude_survey_response_submitted`:

```
GET /v1/compliance/activities?activity_types[]=claude_survey_response_submitted
```